**Q: I run a small brokerage and assumed that anything with Zapier in the name means building an automation first. Is that required before the Zapier for Real Estate plugin will do anything?**

An automation is not required. The Zapier for Real Estate plugin, listed in the Claude marketplace, can run its tasks in either of two ways: once from a chat, or as an automation. An agent who wants to add a single note to a contact could ask for it once in a chat. A brokerage that wants new leads texted as a regular practice could run that task as an automation. The listing offers both modes to agents, teams and brokerages.